**The Salesforce plugin for Claude Desktop**

The Salesforce plugin works together with Salesforce's hosted MCP (Model Context Protocol) server to let Claude in Claude Desktop work with an organization's Salesforce records. An administrator sets it up in one of two places: the Enterprise Admin Console, where the relevant pages sit under **Desktop 3P**, or managed configuration delivered through MDM or a bootstrap server. The marketplace that distributes the plugin is one of the preconfigured plugin marketplaces that Claude Desktop offers.